Before a quarterly review, an engineering manager named Beth wants the usage report she generated in Claude Code three weeks ago and the implementation plan Claude drafted around the same time.

Both should still be under `~/.claude/`. The `/insights` command writes `report.html` and timestamped copies of the report to `usage-data/`, next to the cached per-session analysis data used to build them. Plan files written during plan mode are in `plans/`.

Nearby folders hold other working material. `tasks/` has task lists from the task tools, one directory per list. `paste-cache/` has the contents of large pastes, and `dev-mods/<session>/` has mods that Claude wrote during a session.

Claude Code deletes all of these once they're older than `cleanupPeriodDays`. At the 30-day default, Beth has about a week left to copy her files elsewhere.